**Q: Our MCP server is called "Ticket Tracker", with a space. How do I name its tool in the allow rule so Auto mode doesn't review it?**

In Claude Desktop on 3P, a `permissions.allow` rule in Claude Code managed settings takes the form `mcp__<server>__<tool>`. The server part comes from the `name` in its `managedMcpServers` entry, and the tool part is the tool's name. In both, every character that isn't an ASCII letter, a digit, `_`, or `-` becomes `_`, so `Ticket Tracker` turns into `Ticket_Tracker`. The server's other tools stay outside the rule. Matching is by name, though: if a user's own MCP server has the same server name, a tool of the same name on it is covered too. List only tools you'd let run unattended.